A guest chef in an online cooking class taps a button asking the host to switch on the AI features, and the screen keeps showing "waiting". Oren, who built the school's Windows app, has to find out whether the host said yes so he can clear that message.

The reply comes through `onAICompanionFeatureSwitchRequestResponse`, a callback of `IMeetingAICompanionCtrlEvent` in the Zoom Meeting SDK for Windows. It delivers the response to the app's own request to toggle AI Companion features and carries three bools: `bTimeout`, `bAgree` and `bTurnOn`. The partner-built Zoom plugin in Anthropic's knowledge-work-plugins repository treats the request as approved only when it did not time out and was agreed to, so both flags are tested together.

```cpp
void onAICompanionFeatureSwitchRequestResponse(
    bool bTimeout, bool bAgree, bool bTurnOn) override
{
    if (!bTimeout && bAgree) {
        // Request approved
    }
}
```